**Can an organization-level compliance setting stop plugin scans from running?** *I maintain shared tooling around the Claude Plugins API and want to know what that case looks like in responses, and how the tooling should react.*

A compliance configuration, such as customer-managed encryption keys or zero data retention, can prevent a plugin version's content scan. The API reports this as `status` `errored` with `reason: null`.

What to do depends on whether the configuration still applies. While it is in place, no new scan can run, so store a new version instead. That version is not scanned and reads `content_scan: null`. After the configuration is gone, get a new scan.

Your tooling has two different nulls to handle: a null `reason` inside an errored scan, and a null `content_scan` on the newly stored, unscanned version.